A second Claude model paid off in one shape far more clearly than in the other. On work exceeding one context window, Claude Opus 5.5 delegating to Claude Sonnet 5.5 subagents cost about a third less than Claude Opus 5.5 alone at default effort and showed no measurable loss. This is the orchestrator strategy, which runs up to 25 subagents at a time; for routine work, measure before adopting it. In the other shape, Anthropic recorded a loss on chart reading and, on coding, about 1.4 extra calls per attempt for a small, possibly chance gain. That one is the advisor strategy.